**Is the Claude Code workflow size guideline a hard limit?**

*I set the size to `small` so a dynamic workflow can never exceed a few agents. That's enforced, correct?*

It's not a cap. The size guideline tells Claude how many agents to aim for as it writes a dynamic workflow, and Claude Code passes it along as advice. Choosing `small` is the way to keep runs to fewer agents, but a prompt that calls for a different scale still overrides the guideline. Ask explicitly for a much larger fan-out and you can get one despite the setting.

Separate from the guideline are the runtime agent caps. Those apply no matter which guideline value you've chosen.